Library patrons ask a catalog chatbot which branches are open, and the database answers in milliseconds. The developer has read about background work, running results and wait calls, and wonders whether her `list_branches` tool needs any of that.

It doesn't. When a Claude tool call finishes right away, the application reads the call from its `tool_use` block in the Messages API response, does the work, and formats the answer as a `tool_result` block in a `user` message. In Python:

```python
{
    "type": "tool_result",
    "tool_use_id": tool_use_id,
    "content": "Open now: Central, Riverside",
}
```

The `tool_use_id` value identifies the call being answered.

One warning applies if this quick tool later shares a loop with async tools (slow tools run in the background, on models that support them). When the lookup fails, she should answer the call with a result whose `status` is `failed` and not let the error end the loop.